**Avoiding format bridging in front of Bedrock or Agent Platform**

An operator who doesn't want a gateway to translate Claude Code's requests has an alternative, provided the gateway forwards to Amazon Bedrock or to Google Cloud's Agent Platform. Bridging is needed when clients send Anthropic Messages requests and the upstream accepts something different. If the gateway presents the upstream's own format to clients, that difference never arises. For an Amazon Bedrock upstream this is the InvokeModel format, and for an Agent Platform upstream it is the rawPredict format.